Having just taken over marketing at a kitchenware store, Samir has inherited a product catalogue he has never examined. He doesn't want to check rejected items, listing quality and pricing one by one; he wants a single look at the overall state of the account.

The Google Merchant Center by Markifact plugin, available in the Claude marketplace, has a skill built for a whole-account review: `google-merchant-center-audit`. It runs a Google Merchant Center audit through Markifact and looks at the entire account at once. The areas it covers include disapprovals, the quality of product data, and prices compared against benchmarks. For Samir, that means one review spanning rejected pans, weak product information and pricing, in place of a separate check for each.